**The minimal `settings` object for the Zoom Cobrowse SDK**

The `settings` object is the first argument passed to `ZoomCobrowseSDK.init`, the call that initializes the customer side of the Zoom Cobrowse SDK. In the Cobrowse get-started guide of the partner-built Zoom plugin for Claude, the minimal version has two keys. `allowCustomerAnnotation: true` lets the customer draw, and `piiMask`, the data masking option, has its `maskType` set to `'all_input'`.

```javascript
const settings = {
  allowCustomerAnnotation: true,
  piiMask: { maskType: 'all_input' },
};
```